**I'm on an individual Claude API account and want to pull spend reports programmatically. Also, won't polling those reports burn tokens?**

You're thinking of the Usage and Cost Analytics API, and individual accounts have no credential for it. For organizations, the right credential depends on the organization type and the platform, so there isn't one answer that covers everyone. Without a credential, you estimate your token profile by reading your request-building code. On the second point, the worry is misplaced: calls to `GET /v1/organizations/analytics/usage` and `GET /v1/organizations/analytics/cost` read reports. No model is called, and no tokens are consumed.